For a nightly job that reconciles invoices, a developer has started writing a small HTTP helper with `requests`. It would check every so often what his agent has done. He uses `requests` and `httpx` everywhere else, so a hand-written loop feels natural.

When polling Claude Managed Agents session events from Python, prefer the Anthropic SDK over raw `requests` or `httpx` calls. A hand-rolled loop carries a trap: `timeout=(5, 60)` in `requests` and `httpx.Timeout(120)` are per-chunk read timeouts, so a slowly trickling response can block forever. The SDK installs with `pip install anthropic` and has a method for this job:

```python
import anthropic

client = anthropic.Anthropic()
events = client.beta.sessions.events.list(session_id=session.id)
for event in events.data:
    print(f"{event.type}: {event.id}")
```

`anthropic.Anthropic()` resolves credentials from the environment, such as `ANTHROPIC_API_KEY`, and `session` is the agent session he created earlier.